**OSC 8 escape codes in a Claude Code status line**

OSC 8 escape codes turn ordinary text in a Claude Code status line into a clickable link. The status line is the script-driven bar at the bottom of Claude Code, and the script emits three pieces in order: an opening sequence that carries the URL, the visible text, and a closing sequence with no URL.

```text
\e]8;;URL\a   then   TEXT   then   \e]8;;\a
```

Replace `URL` with the destination and `TEXT` with the words that should appear in the bar.